**Q: Does sequence matter when picking a Managed Agents session back up, or can I do the catch-up steps however I like?**

It matters. For Claude Managed Agents (beta) in C#, work in this order:

1. Open a new stream with `client.Beta.Sessions.Events.WithRawResponse.StreamStreaming(session.ID)`. It comes first, since a stream delivers only later events.
2. Read the status from `client.Beta.Sessions.Retrieve`, then the history from `client.Beta.Sessions.Events.List`.
3. Stop if the turn is over: the session is `terminated`, or its newest status event is an idle other than `requires_action` with no `user.message` or `user.define_outcome` after it.
4. Otherwise answer the calls that the whole history shows still waiting, without starting any call twice. Ignore events with no `ProcessedAt` here, and don't count them as handled.
5. Read the new stream, skipping event IDs already handled.

Don't resend the user message at any point.